Two authors disagree about their add-on for the Model Context Protocol (MCP). One has spent months prototyping and hopes that work earns official status automatically, while the other wanted to skip prototyping entirely. SEP-2133, the Final MCP extensions proposal created 2025-01-21, answers both. Beginning as an experimental extension, the incubation stage for optional protocol additions, is encouraged but not required, so going straight to a proposal was allowed. Incubation also grants no shortcut: graduating to official status goes through the standard SEP process, MCP's formal proposal route, on the Extensions Track. The months were still useful, because the SEP MAY point to the experimental repository and to reference implementations built during incubation as evidence that the extension is practical. The current specification takes precedence over SEP-2133 for anything changed after finalization.